**`client.organization.externalKeys` (Anthropic TypeScript SDK)**

`client.organization.externalKeys` has six methods in the Anthropic TypeScript SDK. `create` (POST) and `list` (GET) use /v1/organizations/external_keys. `retrieve` (GET), `update` (POST) and `delete` (DELETE) use /v1/organizations/external_keys/{external_key_id}. The sixth, `validate`, sends POST /v1/organizations/external_keys/{external_key_id}/validate. The ID is the only argument of `retrieve`, `delete` and `validate`.

```ts
client.organization.externalKeys.create({ ...params })                // -> ExternalKey
client.organization.externalKeys.retrieve(externalKeyID)              // -> ExternalKey
client.organization.externalKeys.update(externalKeyID, { ...params }) // -> ExternalKey
client.organization.externalKeys.list({ ...params })                  // -> ExternalKeysPageCursor
client.organization.externalKeys.delete(externalKeyID)                // -> ExternalKeyDeleteResponse
client.organization.externalKeys.validate(externalKeyID)              // -> ExternalKeyValidateResponse
```